When a role on Claude Platform on AWS is limited to a single workspace, leave Claude Console access out of its IAM permissions. Other principals who need the console can obtain access from a custom policy, from the `aws-external-anthropic:*` grant in `AnthropicFullAccess`, or conditionally from `AnthropicLimitedAccess`. In each case the underlying permission is the same action, `aws-external-anthropic:AssumeConsole`.